**My demo sits silent while a Claude Managed Agents session works, which looks broken on a projector. What should the Java loop print so people see activity?**

Two event kinds cover it: agent messages for the text, and tool-use events for what the agent is doing. With the Anthropic Java SDK (3.3.0 or newer for iterating the stream directly):

```java
for (var event : stream) {
    if (event.isAgentMessage()) {
        event.asAgentMessage().content().forEach(block -> block.text().ifPresent(textBlock -> System.out.print(textBlock.text())));
    } else if (event.isAgentToolUse()) {
        System.out.println("\n[Using tool: " + event.asAgentToolUse().name() + "]");
    }
}
```

`stream` is the result of `client.beta().sessions().events().streamStreaming(session.id())`. A message holds content blocks, and `ifPresent` prints only those that have text. This snippet handles display alone, so a full loop still needs branches for paused tool calls, idle, error and terminated events.